Business-school students use a case-study builder that profiles public companies. Professors keep marking down profiles whose numbers trace back to blog posts, so the developer has started writing a scraper to fetch regulatory filings for Claude.

The web search tool on Claude Platform may cover what the scraper was meant to do. On May 18, 2026, the tool began returning richer SEC filing data. The change made it easier to ground financial research agents, earnings analysis, and due-diligence workflows in primary sources with citations.

A company profile is close kin to those workloads: it needs figures from what the company itself filed, plus a citation a professor can check. The developer can give Claude the web search tool and ask it to base each profile on the company's SEC filings.